In a tutoring web app, the browser sends back the identifier of the worksheet a student uploaded, and the server drops that identifier straight into its request to Claude. During testing, a developer pastes in another student's identifier and gets a summary of the wrong worksheet.

Nothing malfunctioned. Files stored with the Files API on Claude Platform are scoped to the workspace they were uploaded in, and any request in that same workspace can reference them. They are not tied to an end user, conversation, or session. An application should therefore never accept a `file_id` from an untrusted source such as a browser.

The server can keep its own record of which `file_id` belongs to which student and look it up itself. Files that must stay separate belong in their own workspace, accessed only with keys scoped to that workspace.